Customers of Claude Models on Google Cloud (Anthropic managed) find their charges on their Google Cloud bill and receive no invoice from Anthropic. The offering is billed through Google Cloud Marketplace. Anthropic meters the usage and passes it to Google Cloud in increments worth $0.01 USD each, so $1 USD corresponds to 100 of them. These increments are named Claude Consumption Units.